**Open pull requests after switching from observing to enforcing**

Pull requests that were already open while a policy was only being observed may still show the result from that period, which is neutral. GitHub treats neutral as a pass, so those pull requests can merge with no human review after enforcement begins. The remedy in Claude Approvals is to rerun the check on each one before it merges or joins a merge queue. The same neutral outcome appears for files that fall outside every rule in the Claude Approvals policy, and those changes can also merge unreviewed.